**Q: Half the useful information in my PDFs sits in tables. Will Claude actually get which number belongs to which row and column, or just see a jumble of values?**

Tables are among the things Claude can understand when it processes a PDF through the Claude API, and that includes the data relationships within them, not only the individual values. You can therefore ask questions that depend on how the entries relate, such as comparing two rows or pulling out the figures under one column heading. The request is the standard one for PDFs: a `"document"` content block holding the base64-encoded file with the media type `"application/pdf"`, followed by a text block with your question about the table.